If Anthropic's business development team has met with a customer and moved on to pricing questions, the Salesforce opportunity should probably progress a stage, John Albert wrote on August 7, 2026. Catching such changes is the work of a Claude skill that compares internal stage guidance with activity in Gmail and Gong. Updates are proposed with supporting evidence and held until the rep approves, and the reason behind any edit or rejection is noted to avoid the same error. The team calls it the pipeline scanner skill.